**Q: Our Zoom App sits in the meeting sidebar and I'd like to show the meeting topic and work out whether the current person is the host. Which calls give me that?**

Use `zoomSdk.getMeetingContext()` for the meeting and `zoomSdk.getUserContext()` for the person. In the `inMeeting` running context (the meeting sidebar), the first returns fields such as `meetingID` and `meetingTopic`, and the second returns `screenName` and `role`. The Zoom Apps SDK reference in the partner-built Zoom plugin, in Anthropic's knowledge-work-plugins repository, gives the role values there as `'host'`, `'coHost'` or `'attendee'`.

```javascript
if (configResponse.runningContext === 'inMeeting') {
  const meeting = await zoomSdk.getMeetingContext();
  console.log('Meeting ID:', meeting.meetingID);
  console.log('Topic:', meeting.meetingTopic);

  const user = await zoomSdk.getUserContext();
  console.log('Name:', user.screenName);
  console.log('Role:', user.role);
}
```

Here `configResponse` is the result of `zoomSdk.config()`.